**Q: A colleague handed me a checklist that includes the `user.define_outcome` and memory store `access` fixes. We run self-hosted Claude Managed Agents 0.17.0. Are those items ours?**

No. The upgrade changes for 0.20.0 are grouped by the release that you start from, and both items belong to the "From 0.16.0" group, which doesn't apply to a 0.17.0 deployment. Work through the 0.18.0 changes and the 0.17.0 changes, stop at the group for your installed release, and move on to stopping running work.

The groups add up for older installs. A team on 0.16.0 makes the 0.16.0 changes on top of the 0.17.0 and 0.18.0 ones. Nobody has to install the releases in between. To confirm your release, read the number in the name of the archive that you installed from.